Staying in the same code execution sandbox across Claude API requests is the client's job in a hand-written tool-use loop. Code execution, including the dynamic filtering done by the web tools, causes a response to carry a container. From that point on, each request needs the newest ID received, whether it is an ordinary follow-up or the resume of a turn paused with `pause_turn`. The value comes from `container.id` on the response and is sent in the `container` parameter.